**I thought Claude could read whatever I can read in Microsoft 365. So why is it refusing a document that opens fine for me, and why are some emails missing from folder lists?**

Your organization may be blocking content by sensitivity label. On Enterprise plans, an organization can block certain Microsoft Purview sensitivity labels in Claude. When it does, the Microsoft 365 connector refuses any file or email that carries a blocked label. It also refuses an item whose label can't be determined. Both refusals happen even if you can open the item yourself in Microsoft 365, so your permissions aren't the only factor. The same block explains the gaps you noticed, since mail folder lists leave those emails out.